**Sign out everywhere: what it ends and what it leaves open**

Sign out everywhere is a beta Admin API operation for Claude Enterprise, and it needs a key with the `write:members` scope:

```
POST /v1/organizations/users/{user_id}/sign_out
```

It terminates the member's sign-in sessions, trusted devices, and OAuth tokens for your organization. It does not remove the member or bar re-entry, so they can sign in again at once. The operation is available whichever single sign-on mode the organization uses.